A bootcamp instructor needs an ordered routine for students who debug by guessing. One outline he can study comes from the "Debugging Guide for Autonomous Development", a prompt written for the coding agent in the archived `anthropics/riv2025-long-horizon-coding-agent-demo` repository.

Its Systematic Debugging Framework has seven steps:

1. Stop and analyze with the Think tool, writing out the reasoning before acting.
2. Perform root cause analysis.
3. Debug by problem type: frontend, backend or integration.
4. Apply the console.log strategy of descriptive, well-placed logs.
5. Consult common issues and solutions.
6. Follow the 15-Minute Rule when stuck that long.
7. Verify after fixes.

Analysis comes before any change because the guide's core principle is "Think First, Act Second". Verification comes last because the guide says never to assume that a fix worked.